Watching a bucket for new objects under `slab/` or `safeguards-data/slab/` confirms an Enterprise Frontier Safeguards (EFS) setup on Claude Platform, but two situations need another method. When the bucket is held by the customer and not by the platform, the check for a linked workspace applies. When the platform's bucket is already receiving data from another workspace, the platform turns to the EFS setup guide and its "Check your setup" procedure.